**What counts as activity for a project under Claude Enterprise retention?**

*Q: I'm fairly new to this. Our admin turned on a retention limit for our Claude Enterprise organization, and I have a project I built months ago. What decides when its countdown begins?*

A: The countdown depends on when the project was last updated. Under custom data retention on a Claude Enterprise plan, a project's retention period starts from the time of its most recent update, and updates include creating a chat in the project or modifying the project knowledge base. A project built months ago whose knowledge base you changed yesterday is therefore measured from yesterday. Once a project reaches the end of its period, it is permanently deleted together with the chats and artifacts inside it.